VideoRecompress Studio is a plugin listed in the Claude marketplace on claude.com. It lets an AI agent operate the VideoRecompress Studio program on a Windows PC in order to shrink video files. Compression uses the H.265 or AV1 video formats together with GPU encoding, and the agent can process a single file or a whole folder. According to its marketplace listing, the plugin runs locally on the user's own files.